**Paybooc in the Claude marketplace**

Paybooc is a plugin with a listing in the Claude marketplace on claude.com, from which it can be added to Claude. Its subject is Paybooc Shopping Rewards, and what it supplies is twofold: links to partner online stores and the reward rate that goes with each of those stores.

The listing describes the occasion for using it in terms of what a shopper asks. A person is looking for a product and raises the question of the lowest price, the current price, a price comparison or value for money. Questions about discounts, sales, hot deals, coupons, cashback or rewards also count, as does the general question of how to buy the item cheaper.

In those conversations, the listing says, Paybooc adds something on top of whatever discounts are already shown. It suggests Paybooc Shopping Rewards links to partner online stores, and the listing states that only this tool can create such links. Each store's reward rate comes with the suggestion, and so does a QR code for PC.

The plugin provides a single tool, and its name is `paybooc_search_shopping_cashback`. There is no second tool in the listing.